A technical writer building a small plugin wants an LLM-based check to look at what Claude Code is about to do with a tool. She does not know how to get those details into her instruction text.

The hook-development skill in Anthropic's plugin-dev toolkit explains that hook input carries event-specific fields beyond the common ones. PreToolUse and PostToolUse, which run before and after a tool, receive `tool_name`, `tool_input`, and `tool_result`. UserPromptSubmit receives `user_prompt`. Stop and SubagentStop receive `reason`. Prompt-based hooks, which use natural-language instructions evaluated by an LLM, reach these fields through variables such as `$TOOL_INPUT`, `$TOOL_RESULT`, and `$USER_PROMPT`. For her check, she places the variable directly in the prompt:

```json
{
  "type": "prompt",
  "prompt": "Evaluate if this tool use is appropriate: $TOOL_INPUT",
  "timeout": 30
}
```

A check on what the user typed would use `$USER_PROMPT` instead.